Nothing comes back in `data` when an engineer at a smart-home company lists the rate limits of the Claude workspace behind its voice assistant. She wonders whether the assistant has no caps at all.

It does have caps. By default, the workspace list endpoint of the Rate Limits API (`/v1/organizations/workspaces/{workspace_id}/rate_limits`) leaves out any rate limit group, such as a model group or the `batch` group, that the workspace doesn't override. Such a group inherits the organization's limits.

Passing `include_inherited=true` changes which entries appear. The `data` list then holds one entry for every group that both applies to the workspace and has an organization-level value, including groups with no override whatsoever. For a model group, "applies" means that the workspace can access at least one model in that group. The request needs Admin API credentials.